**Running the server without the supplied stacks**

A translation agency's administrator prefers plain virtual machines, so she starts the self-hosted Claude Managed Agents server under a service manager. Her agent's scripts fetch terminology files online, and she adds the egress gateway, an optional proxy between sandboxes and the internet.

Doing so means turning on a separate listener for the gateway, by default on port 8410 on every interface. It asks for the gateway's key, but it speaks plain HTTP, and its answers carry stored credential values.

The Compose stack and the server Helm chart let only the gateway reach this listener. Her installation uses neither, so that restriction is her job. Any other way of running the server must do the same thing. She writes a firewall rule that accepts traffic to port 8410 from the gateway alone.